One shared inbox for five channels is a feature claimed in a Claude marketplace plugin listing aimed at WooCommerce support. Email, Facebook Messenger, Instagram DMs, WhatsApp Business and live chat on a website are all managed from that single place, the listing says. The plugin that makes this claim on claude.com is WooCommerce Customer Support by Chatway.